**We've got a folder of screenshots, PDF reports and Jupyter notebooks for a Claude Managed Agents agent to look through. Which built-in tool opens those?**

The `read` tool handles all three. It is one of the eight built-in tools of `agent_toolset_20260401`, the prebuilt toolset in Claude Managed Agents, and it reads a file from the local filesystem, including text, images, PDFs and Jupyter notebooks.

Note the word "local": `read` is for files on the filesystem. Content that sits at a URL is the job of a different tool, `web_fetch`. As a file tool, `read` is run by Anthropic on the session's container in a `cloud` environment, and your own worker supplies and runs it in a `self_hosted` environment.